**`left_click_drag` (Claude Messages API browser toolset)**

`left_click_drag` is a browser toolset action in the Claude Messages API that presses at `from`, drags to `target` and releases. Both endpoints must be coordinate targets of type `BrowserCoordinateTarget`, which are points measured in viewport pixels. Element references are not accepted for either field. An optional `tab_id` completes the input. An example:

```json
{
  "from": {"type": "coordinate", "x": 100, "y": 200},
  "target": {"type": "coordinate", "x": 400, "y": 200}
}
```